The staging container for a board-game rules assistant was given all the variables for short-lived sign-in, has no API key, and still authenticates to the Claude API with a different credential. Its base image turns out to set `ANTHROPIC_PROFILE`.

Profiles occupy two separate places in the Anthropic SDK's five-tier credential order. A profile named explicitly through `ANTHROPIC_PROFILE` is tier 3. The environment variables for Workload Identity Federation (exchanging an identity provider's JWT for a short-lived Anthropic token), such as `ANTHROPIC_FEDERATION_RULE_ID`, are tier 4. The implicit active profile is tier 5. The first source to yield a credential wins, so the explicit profile took priority.

Removing `ANTHROPIC_PROFILE` from the container lets the federation variables win. The implicit active profile poses no such conflict, since the SDK uses it only when no earlier source yields a credential. `ant auth status` reports which source won.